Hard-coded strings such as `state = "test123"` got a plant-identification site's login prototype running, and now they have to go. The site's Python back end signs users in with Claude (beta) and posts its values to `auth.claude.com` as a pushed authorization request (PAR).

The Python pattern creates fresh values on every click, using the `secrets` module and authlib:

```python
import secrets
from authlib.oauth2.rfc7636 import create_s256_code_challenge

state = secrets.token_urlsafe(32)
nonce = secrets.token_urlsafe(32)
code_verifier = secrets.token_urlsafe(64)
code_challenge = create_s256_code_challenge(code_verifier)
```

`state` and `nonce` each use 32 as the argument, and the code verifier uses 64. The challenge is derived from the verifier. The PAR body carries `state`, `nonce` and `code_challenge`, with `code_challenge_method` set to `"S256"`. The verifier isn't in that body. It's stored in the user's session with `state` and `nonce` and is sent later with the code exchange.